**One Claude API request, followed from send to finish**

Latency on the Claude API is judged per completed task, by the wait that users actually feel. Following one request in order shows where each of the four latency measures applies.

*The request leaves.* The first interval is time to first token (TTFT), and it has two components. One is a floor set by the model in use. The other is the time the model spends reading any part of the prompt that is not cached.

*The response starts.* If the model thinks first, the opening tokens are thinking. They are output tokens for latency purposes, and they count whether the application displays them or not.

*Something usable appears.* Time to first visible output ends here, at the first text or at the start of a tool call. For a response that begins with thinking, this point comes only once the thinking is complete, regardless of the display setting. A display setting can even push the first text later.

*Tokens keep arriving.* Output speed, in tokens per second (OTPS), is the rate between the first token and the last. Thinking is part of that rate.

*The response completes.* Time to finish ends at this point.

The user's clock also runs while the model is doing nothing. A request can sit in a queue, cross the network, be retried after a rate limit, or wait on a compaction, on tool execution or on the application's own processing. All of this is time outside the model. It adds to the task's wall-clock time, and trimming it is one of the five ways to shorten a task, alongside fewer calls, a shorter TTFT, fewer output tokens and faster output.